**Will the company's existing Claude organization carry over?**

Staff at an architecture firm already use Claude through a Claude Enterprise organization. A developer there is now building a tool that drafts project specifications, hosted in a Google Cloud project. He assumes that once he finishes setup he will land in the organization that his colleagues know.

That assumption is wrong for Claude Models on Google Cloud (Anthropic managed), the Claude API that Anthropic runs and that is reached through Google Cloud. Its setup steps create a new Anthropic organization for the Google Cloud project. The new organization stands apart from any Anthropic organization the company already has, and a Claude Enterprise organization is no exception.

The developer should therefore plan on setting up a fresh organization, entering its name, entity type, country and intended use. When he later clicks **Open Claude Console**, he is signed in to that new organization.